# GitHub App installations in the Claude Compliance API activity feed

The Claude Compliance API lists an organization's activities at `GET /v1/compliance/activities`. Two activity types in that feed describe the connection between the organization and a GitHub App installation. An installation is a GitHub organization or user account where the App has been installed, and the App in question is either the Claude GitHub App or the Claude Approvals GitHub App.

The first type, `github_app_installation_linked` (object `GitHubAppInstallationLinked`), appears when an installation is linked to the organization. From then on, the organization's Claude Code features can act on that GitHub account's repositories through the installation. The second type, `github_app_installation_unlinked` (object `GitHubAppInstallationUnlinked`), marks the reverse step: the link is removed, and Claude Code features can no longer act on those repositories through it.

Both activities identify the installation with `github_installation_id`, a required number assigned by GitHub. Two optional fields describe the account behind it. `github_account_login` is the login of the GitHub organization or user account where the App is installed, and `github_account_type` is either "Organization" or "User", as GitHub reports it. Either field can be null.

Because two different Apps produce these events, an optional `github_app` field tells them apart. Its schema allows `"claude_approvals"`, `"unspecified"` or null. The field is set only for the Claude Approvals GitHub App, with the value `claude_approvals`. An activity without the field concerns an installation of the Claude GitHub App, so a missing `github_app` carries meaning of its own.